**Adding web search to an existing agent loop**

A loop written only for tools that the application runs has a gap once a server tool such as web search is added to its Claude Messages API requests. The API can now stop a turn at the server-side iteration limit, and it may do so more than once before the turn is complete. The loop needs a branch that keeps continuing through those repeated stops and returns the ID from `container` when a response has one. The `stop_reason` for that branch is `pause_turn`.